Every few months, platform engineer Dilnoza replaces the long-lived API keys stored across her team's repositories, and she would rather not add another one just so Claude can work on pull requests.

Claude Code Action supports Workload Identity Federation (WIF), which removes that chore. During a run, the action obtains the workflow's GitHub Actions OIDC token, an identity token that GitHub issues to the workflow, and exchanges it for a short-lived Anthropic access token. That access token authenticates the action to the Claude API. With WIF there is no `ANTHROPIC_API_KEY` secret to create, store or rotate.

Adopting it takes a one-time setup in the Claude Console by someone with admin access to the Anthropic organization. After that, Dilnoza passes a few federation inputs to `anthropics/claude-code-action@v1` in the workflow and grants the job the `id-token: write` permission.